How does an app built on Sign in with Claude (beta) learn that it should stop treating a user as logged in? Waiting for word from Anthropic won't work, since no notification goes to the app when the user's sign-in connection, the lasting link between the app and their Claude account, comes to an end. The sign shows up in the app's own requests: it tries to refresh the user's tokens, and the refresh gets `invalid_grant`. From that response on, the app counts the user as signed out.